**Q: Claude API connection error. Where do I even start looking?**

Start with whatever controls your outbound traffic. Check whether any firewall rules or network restrictions are blocking the connection to the Claude API endpoint, meaning the address your requests are sent to. This check makes sense early on because a connection error from the Claude API usually points to something on your side, with the firewall, the network, and a VPN as the potential causes. Should you find a rule or restriction that stops the traffic, change your firewall or network settings so the connection can go through. While you're troubleshooting, also make sure that no VPN is in use when you run the request.